**Q: Oops. While setting up Claude Tag I sent `@Claude connect` and, instead of a code, Slack told me Claude isn't in the channel. Did I break something?**

Nothing is broken. That notice appears when you send the command before inviting Claude to the channel. It comes with an **Add Them** button: click it, then send `@Claude connect` again as a new message with no other text. Claude should then reply with the pairing code that connects your Slack workspace to your Claude organization.

To avoid the notice, run `/invite @Claude` in the channel first. Getting the code requires being a Slack workspace admin or Grid org admin, and the Claude organization needs a Team or Enterprise plan for Claude Tag.